**Seeing which tools an MCP server offers**

To find out which tools a Model Context Protocol (MCP) server makes available, and what inputs each one takes, a developer can browse them in the MCP Inspector, the browser-based testing tool of the Python MCP SDK. Every available tool is listed in one place, and picking one reveals its details along with fields for its inputs. That place is the Tools tab, which in version 2 appears after connecting to the server.